`incident-init` is the automatic skill in the claude-tag-oncall plugin for @Claude in Slack. It runs by itself on Claude's first contact with an incident or alerts channel, which can mean being invited, the first @-mention, or the channel having just been created. There it loads the existing oncall memory, the shared notes that teams write through `oncall-init`. A person can also trigger it by saying "@Claude load the oncall setup here".